**My OAuth server keeps answering Claude Tag's grant with `invalid_grant`, and I've run out of things to check. Can I forward the whole logged exchange to Anthropic?**

Send the request and response that your server logged, but take the tokens out first. For an authorization server connected through Claude Tag's federated agent access, that logged pair is what your Anthropic account team asks for, and a token itself must never be sent.

Look closely at both halves. The `POST` to your token endpoint carries Claude's identity token in the `assertion` field, and a successful response carries `access_token`. Remove those values. Anthropic's logs record why a token was refused or not issued, so the time and connection name are enough to find the entry. Add your organization name, the channel, the time zone, and the error text Claude reported.